A ferry operator's developer writes a checker that refuses staff chats with Claude when they mention next season's unpublished timetable. In testing, one refusal turns into a wall: an unrelated question about fonts, asked in the same chat, is refused too.

The checker is an AI security server for Inference hooks, the Claude Enterprise feature that sends governed prompts to an organization's HTTPS service for an allow or deny verdict before inference. Each request includes the whole conversation, so the denied timetable message is sent again with every later message. A server that evaluates the whole transcript finds it each time and denies again.

The block lasts until the user removes the denied content from what the app sends next. That includes any file Claude would read again, such as an attached copy of the timetable.